Before connecting accounts to a publicly shared Claude artifact, a user should check what the artifact can access. Anthropic gives this warning because, in its words, "We haven't verified everything these artifacts do." Making one's own version of such an artifact leaves ownership of the original with its maker, and saved data doesn't come along with the copy. These terms cover artifacts, the tools built by describing them to Claude, on the public Explore page.